Tomás, a data analyst, set up a small database helper for Claude on his laptop. After connecting Claude Desktop to his team's analytics server over SSH, he wonders which machine will now start the helper.

It depends on how the MCP server was added. In a Claude Desktop SSH remote session, three kinds run on the host:

- a server in a plugin that Claude Desktop copies to the host, other than a plugin in the `org-plugins` directory
- a local server that a user added under **Settings > Developer**
- a server in Claude Code's own configuration on the host, such as the SSH user's `~/.claude.json` or a project's `.mcp.json`

Tomás added his helper under **Settings > Developer**, so it runs on the analytics server. Managed MCP servers and those in `org-plugins` plugins run on, or are reached from, the device instead.